A student named Oliver is building his first Claude Code plugin marketplace. His plugin lives in `plugins/formatter`, and because `marketplace.json` sits in `.claude-plugin/`, he assumes he must climb up a level to reach it.

A relative-path plugin source needs no climbing. It is a string naming a directory inside the marketplace, resolved from the marketplace root, the directory that contains `.claude-plugin/`:

```json
{ "name": "formatter", "source": "./plugins/formatter" }
```

The string must start with `./`, unless it is a bare name that resolves under the directory set in `metadata.pluginRoot`. Writing `"."` alone means the root itself, and a path containing `..` fails validation. Relative paths work when the marketplace comes from a `github`, `git`, `file`, or `directory` marketplace source. They can't resolve under a `url` marketplace source, and a `settings` source rejects them.